Filtering and selecting Model Context Protocol (MCP) primitives by their annotations touches the question of how those primitives get organized and surfaced, which ties in the Tool Annotations IG. Skill discovery and progressive disclosure overlap with the grouping of primitives, which ties in the Skills Over MCP WG, maintainer of the published Skills extension. These overlaps make both of them related groups of the MCP Progressive Disclosure Working Group.